A colleague told Tomasz that she had registered a new key config with Anthropic that morning. Tomasz, an on-call engineer at a media company, wants to confirm that it exists. His first idea is a script that downloads every record and sorts the lot by date.

Sorting is unnecessary. The Claude API's List External Keys endpoint, `GET /v1/organizations/external_keys`, orders its results by creation time, newest first. The most recently created external key config in the organization therefore sits at the top of the `data` array on the first page. Tomasz can even ask for a single result with the `limit` query parameter:

```bash
curl "https://api.anthropic.com/v1/organizations/external_keys?limit=1" \
    -H 'anthropic-version: 2026-10-21' \
    -H "Authorization: Bearer $ANTHROPIC_API_KEY"
```

The ordering follows creation time, so `created_at` is the field he checks against this morning's date.